The Claude for Nonprofits page quotes a nonprofit that thinks of Claude as "a research fellow who never gets tired." The organization said its one-person government affairs team, with Claude's help, turned an analysis of more than 750 state anti-trafficking policies into recommendations. Local advocates can take those recommendations to their legislators to close gaps that leave people vulnerable.